**Claude Tag: where it responds in Slack channels**

Claude Tag, the app that brings Claude into a connected Slack workspace, responds in channels only where it has been added and addressed. Admin controls narrow that baseline further. They cover who can invoke Claude Tag, what changes in guest and Slack Connect channels, a version setting applied per scope, limiting Claude to chosen channels, delegating administration or a single channel's setup, and quieting or removing it. One-to-one DMs are a separate surface from channels.